The Anthropic SDK for Rust Code of Conduct, kept in the anthropics/anthropic-sdk-rust GitHub repository, sets out five expected behaviors. Participants are to use welcoming and inclusive language, respect differing viewpoints and experiences, and accept constructive criticism gracefully. They are also asked to focus on what is best for the community and the project and to show empathy toward other community members.